Anthropic's Optiver case study reports that Claude reduced developer time on certain large-scale exchange connectivity projects from about two years to 60 to 90 days. The comparison is with a year earlier, and it covers work on building and maintaining exchange connectivity, the links that let the trading firm's systems trade on an exchange. The figure applies to certain large projects only.